**Reusing one JSON payload to count Claude tokens on different clouds**

A JSON payload built for counting Claude tokens on Microsoft Foundry keeps its structure when sent to Google Cloud (Anthropic managed), Claude Platform on AWS or Amazon Bedrock. The conversation goes in `messages`, the system prompt in a `system` array of `{"type": "text", "text": ...}` blocks, and each tool in `tools` with its `name` and `input_schema`, next to `model` and `"thinking": {"type": "adaptive"}`. This is the body of the beta count_tokens method, written here with Bedrock's prefixed model ID, where the other three use `claude-opus-5-5`:

```json
{
  "messages": [{"content": "Hello, world", "role": "user"}],
  "model": "anthropic.claude-opus-5-5",
  "system": [{"type": "text", "text": "Today's date is 2024-06-01."}],
  "thinking": {"type": "adaptive"},
  "tools": [
    {
      "name": "name",
      "input_schema": {
        "type": "object",
        "properties": {"location": {"type": "string"}},
        "required": ["location"]
      }
    }
  ]
}
```